Seeing the same email address or API key name more than once in a day's Claude Code usage results doesn't mean the data is duplicated. Remote sessions and local sessions, for instance, differ in `is_remote` and so land in different records. The same split happens when `terminal_type`, `customer_type` or `subscription_type` differs. The Claude Code Analytics API returns one record per combination of those four values for each actor, its term for a user or API key.